**Migrating a tenant-per-workspace setup for custom Skills from Claude Platform on AWS to Google Cloud. Does the isolation carry over as is?**

No, the two clouds grant access at different levels. On Claude Platform on AWS, an IAM policy can name one workspace and allow or deny access to it, which suits a workspace-per-tenant design. On Claude Models on Google Cloud (Anthropic managed), an IAM role applies to every workspace in the Google Cloud project. Workspaces that share a project don't limit who can read, use or manage their resources, so recreating your tenant workspaces inside one project leaves their custom Agent Skills unseparated. Review the cloud platform access rules before you move tenants.